**Picking a turn back up after my worker restarted**

*My worker saved a Claude API response and then died. The saved content ends on a `server_tool_use` block with no result. How do I carry on?*

Check the saved `stop_reason`. A `server_tool_use` block records a call to a tool that Anthropic runs, such as web search, and a missing result means the tool hasn't run yet.

- With `pause_turn`, send the assistant content back unchanged.
- With `tool_use`, run your client tools, then send the response back followed by a new user message of `tool_result` blocks.

Include the same `tools` in both cases. The API executes the pending server tool at the start of that next request. If the request enables Resumable Messages (beta), continue a `pause_turn` response with its resumption token.